**Q: We get a pile of customer comments every day, and I'd love for Claude to sort them so my backend can route each one. Which Claude Platform feature fits that job?**

Structured outputs fits it well. With this Claude API feature, you send a JSON schema with the request and Claude's response follows it, which makes it a good match for content classification. For each comment, you can ask for fields such as category, tags and sentiment, and get them back as JSON that matches your schema. Take a comment like "Great product, but the delivery was slow." Your request asks Claude to classify it, and your backend then reads the category field and decides where the comment goes. The point of the approach is to turn free-form content into categories that application code can act on.